Just-in-time context retrieval is a pattern that the Claude API memory tool supports on Claude 4 and later models. Under it, an agent does not load all relevant information at the start. It writes what it learns to memory files, which persist between sessions, and reads a file back when it needs the contents. The active context therefore stays on the current task. The benefit is most relevant to long-running sessions, whose accumulated material would otherwise overwhelm the context window.